**Tone and voice in plugin-dev's system prompt design guide**

Plugin-dev's System Prompt Design Patterns guide, part of its agent-development skill for Claude Code plugins, says that an agent's system prompt should be written in the second person and address the agent directly. It rejects both third-person descriptions of the agent and first-person statements, and it contrasts the forms like this:

```
✅ You are responsible for...
✅ You will analyze...
✅ Your process should...

❌ The agent is responsible for...
❌ This agent will analyze...
❌ I will analyze...
```